# Reference: what role restrictions look like to a Claude Enterprise member

On Claude Enterprise plans, a custom role can restrict features, connectors, individual connector tools, and models for members whose role is set to "Custom." Each restriction has its own appearance, so a member's description usually tells an admin which kind is involved.

| Where | What the member sees | What it means |
|---|---|---|
| A feature such as Cowork | Greyed out, with "Contact your admin to request access to this feature." | The member doesn't have the feature. |
| Connector menu | A connector is absent | The connector is blocked. Connectors with at least one granted tool do appear. |
| Connector settings | A grayed-out tool with "This tool is not enabled for your role. Contact your administrator." | The tool is blocked. |
| Connector settings | A personal approval menu limited to "Ask" and "Never" | The tool is capped at "Needs approval." |
| Conversation | Claude reports it has no tool for the task | The member asked for a blocked tool. |
| Conversation | An approval prompt without "Always allow" | The tool is capped at "Needs approval." |
| Model picker | A model isn't listed | The model is disabled. |
| Effort menu | The options stop early | The role's cap has been reached. |
| Claude Code CLI | `/model <disabled-model>` returns an error | The model is disabled. |

Some restrictions display a message and others remove the item entirely. Features and blocked tools come with explanatory text, while blocked connectors and disabled models are left out of their menus. The connector rows apply where connector permissions are configured, and the model rows where model access is configured.